**Paths that may stay readable after an srt grant refresh**

On Windows (alpha), a path that Anthropic Sandbox Runtime meant to take out of the user-profile read grant can remain readable to sandboxed commands until its entry is actually removed. This happens when the refresh run by `initialize()` finishes but cannot remove some entries, as with access denied or an unreachable volume. The session is not stopped. The run's result comes from `getWindowsProfileReadRefresh()`, and the affected paths appear at each start, for as long as their entries last, in `getWindowsProfileReadWarnings()` as `profile_stale_allow`.